**Reference: The 24 Tools of the SpotDraft Plugin for Claude**

The SpotDraft plugin, which connects Claude to a SpotDraft contract workspace, lists 24 tools in the Claude marketplace. Twenty have names that start with `get_`. The other four are `add_contract_comment`, `create_contract_approvals`, `create_legal_intake` and `delete_legal_intake`. The groups below sort all 24 by subject.

**Retrieving contract information (11 tools)**
- `get_contract_list`
- `get_contract_details`
- `get_contract_content`
- `get_contract_status`
- `get_contract_types`
- `get_contract_versions`
- `get_contract_activity_log`
- `get_contract_approvals`
- `get_contract_download_link`
- `get_contract_key_pointers`
- `get_related_contracts`

**Contract comments and approvals (2 tools)**
- `add_contract_comment`
- `create_contract_approvals`

**Legal intake (4 tools)**
- `create_legal_intake`
- `delete_legal_intake`
- `get_legal_intakes`
- `get_legal_intake_by_id`

**Counterparties (2 tools)**
- `get_counter_parties`
- `get_counter_party_details`

**Templates (3 tools)**
- `get_templates`
- `get_template_details`
- `get_template_metadata`

**Key pointers and analytics (2 tools)**
- `get_key_pointers`
- `get_analytics_catalog`

A few naming details are easy to miss. The counterparty tools split the word with an underscore, as `counter_parties` and `counter_party`. Key pointers appear in two tool names, `get_contract_key_pointers` and `get_key_pointers`. Approvals also appear twice, once in `get_contract_approvals` and once in `create_contract_approvals`. Legal intake is the only group whose names cover creating, deleting and getting, and `delete_legal_intake` is the single tool among the 24 whose name begins with `delete_`.